Authentication, authorization and payment can all stay on the Google side while Anthropic itself serves the Claude requests. In this arrangement a developer signs in with Google credentials, permissions are governed by Google Cloud IAM, and usage is billed by way of Google Cloud Marketplace, all tied to the customer's own Google Cloud project. The product that splits the work this way is Claude Models on Google Cloud (Anthropic managed), which should not be confused with Claude on Vertex AI, a service that Google operates.